# Defaults of the two telemetry keys in Claude Desktop on 3P

`disableEssentialTelemetry` and `disableNonessentialTelemetry` are the keys that control, respectively, crash, error, and performance reports and product-usage analytics in Claude Desktop on third-party (3P). Each defaults to `false`, so both categories are on. Devices that get their configuration from a bootstrap server are the exception: there, both keys count as `true` until the server's response sets them. Product analytics keep going to Anthropic only if both keys are `false`.